`references/learning-commons-kg.md` is the file that Anthropic's `k12-lesson-differentiation` skill points to for standards grounding when the Learning Commons Knowledge Graph is connected. For a social studies lesson, Claude is told to use the Social Studies part of that file, following Step 2 (Ground in standards) in SKILL.md. If the Knowledge Graph is not connected, Claude is to proceed from best knowledge and add the disclaimer footer to the teacher plan.